**`allowed_hosts`, `hostHeaderValidation`, `allowed_origins`, and `originValidation`**

`allowed_hosts` (Python) and `hostHeaderValidation` (TypeScript) are where an MCP server built for Claude's experimental file transfers lists its own host name. Add the name there if the server responds with `421`, or with `403` and `Invalid Host`. `allowed_origins` (Python) and `originValidation` (TypeScript) cover a browser-based client that the server refuses with `403` and `Invalid Origin`. The Python setting takes the client's origin, while the TypeScript setting takes the client's host name.